**Q: We track our agents mostly with aggregate benchmark scores. How does Ramp figure out why an agent failed?**

Ramp leans on individual traces, meaning the record of steps an agent took in one run. In an Office Hours conversation with Boris Cherny of Anthropic, Ramp CTO Rahul Sengottuvelu said the company tried to focus more on studying individual traces and less on aggregate-level benchmarks. He granted that benchmarks give a lot of information across models, but said there is usually a "correct trace": the command the model should have run in a given scenario. The team then asks why the model did not get there. It might be a context issue, or the model might not have access to the right tool.